A developer at an event ticketing business builds a reminder that tells control owners to redo their security sign-offs in the company's Claude organization. It fires only when an "ended automatically" event arrives, and a sign-off has passed its end date in silence.

The Compliance API's Activity Feed does not promise that event. Its `org_security_control_attestation_updated` activities track attestations, the values saved for controls on the Security posture page, and `lapsed` marks an automatic end. Three gaps apply. An attestation of a manual control never gets a `lapsed` activity. Not every change that could end an attestation gets one. And not every end date that arrives gets an activity, so code should not wait for one.

For end dates, the reminder can run its own schedule from `review_date`, the UTC day on which an attestation is due to end. Current results come from the Security posture results endpoint.